Only the first twenty lost-property entries ever get processed by a tram operator's agent. The screenshots show why: after each attempt to move down the list, the old depot software displays exactly the same rows.

The agent runs on Claude's computer use tool, which lets Claude operate a desktop by screenshot, mouse and keyboard. Its scroll action takes two things, a direction and an amount. The direction can be up, down, left or right. Some applications simply don't react to scrolling, however, and changing the amount is not the only option there. A keyboard alternative such as Page Down can help when a scroll has no effect.

The developer adds a line to the prompt: if the list looks unchanged after scrolling, press Page Down and take a new screenshot. Reviewing the next run's log shows whether the depot software responds to the key.